**Several agents use one memory store. Safe with the stock webhook handler?**

*We plan to attach the same memory store to many Claude Managed Agents sessions, all served by the sample webhook handler on one self-hosted box. I assumed each session gets a private mount.*

That assumption doesn't hold for this handler. It runs every claimed work item in one process, and items from separate webhook deliveries run at the same time. Those sessions share a single filesystem, including both `/workspace` and `/mnt/memory`.

Sessions that attach the same store are exactly the case that needs attention, so read Anthropic's guidance titled "Isolate sessions that share a store" before deploying. For stronger isolation in general, choose the sandbox-per-session pattern, where a poller launches a fresh sandbox with a fresh filesystem for each claimed session. Prebuilt self-hosted workers are in beta.